A delay of a few seconds can separate the moment a Managed Agents session goes idle from the moment its output files are listed. Code that reacts to the idle status by collecting results straight away may therefore find fewer files than the agent wrote. The lag concerns the session-scoped file list, which Java developers request from the Anthropic SDK's beta `client.beta().files().list(...)` using `.scopeId(session.id())` on `FileListParams`.